**`device-change` (Zoom Video SDK for Web)**

`device-change` fires in the Zoom Video SDK for Web when a device is plugged in or removed. The example handler in the Zoom plugin's event-handling guide takes no payload argument. Instead it refreshes the device lists by calling three methods on the `stream` object: `stream.getCameraList()`, `stream.getMicList()` and `stream.getSpeakerList()`.

```javascript
client.on('device-change', () => {
  console.log('Device list changed');
  // Refresh device lists
  updateCameraList(stream.getCameraList());
  updateMicList(stream.getMicList());
  updateSpeakerList(stream.getSpeakerList());
});
```